**Cleaning up after testing an MCP server**

Once you have finished experimenting with an MCP (Model Context Protocol) server in Claude Code, you can unregister it, though doing so is optional. Success is reported in two parts: a message like `Removed MCP server "claude-code-docs" from local config`, and a `File modified:` line that identifies the file Claude Code updated. The command that does the cleanup takes the server's name as its argument:

```bash
claude mcp remove claude-code-docs
```